A backend developer for a warehouse inventory assistant wants another model to take over when Claude declines, and she would like to express that in the request itself. She is also unsure which settings would apply to each try.

Server-side fallback on Claude Platform fits her goal, because it works through a request field named `fallbacks`. The "Server-side fallback requests" page covers three subjects she needs before shipping: the rules for the `fallbacks` field, how each attempt's settings resolve, and how it works with other features. She checks her planned field contents against the rules. To learn which settings each attempt ends up with, she reads the part on resolution. Finally, she lists the other Claude Platform features that the assistant uses and checks how server-side fallback works with them.